Priyanka, a data engineer, keeps a `Read` deny rule on a folder of raw exports so Claude's file tools stay out of it. Later she added that folder to the sandbox's `allowRead` list so her shell scripts could use it. Now a shell command naming a file in that folder got stopped, even though auto-allow is on.

Claude Code can do this. Bash sandboxing limits where Claude's shell commands write and connect, and auto-allow approves most sandboxed Bash commands without a prompt. One exception covers some commands that name a path under a `Read` or `Edit` deny rule: Claude Code can still ask about or block them, even when the path appears in `allowRead`. The exception requires Claude Code v2.1.345 or later. Listing the folder in `allowRead` therefore does not guarantee a silent approval while the deny rule covers that path.